# Context edits, their triggers and their units

The `context_management` parameter of the Claude API holds a list of edits, each of which changes what stays in the context window. Two edit types matter for long agent sessions, and both are enabled through betas. `clear_tool_uses_20250919` performs tool-result clearing, which removes old tool outputs while keeping the record that the calls happened. `compact_20260112` performs compaction, which condenses the conversation into a summary.

Each edit carries its own `trigger`, and both accept the same shape: `{"type": "input_tokens", "value": N}`. Because the thresholds are separate, a developer can decide at what input size clearing fires and, independently, at what size compaction fires.

The clearing edit has two further settings that are measured in different units.

| Field | Unit | Example |
|---|---|---|
| `trigger` | input tokens | `{"type": "input_tokens", "value": 200_000}` |
| `keep` | tool uses | `{"type": "tool_uses", "value": 6}` |
| `clear_at_least` | input tokens | `{"type": "input_tokens", "value": 30_000}` |

`keep` is therefore a count of tool uses, while `clear_at_least` is an amount of tokens.

A demonstration in the Claude Cookbook, published March 20, 2026, showed how two triggers interact. A research agent read files in two batches, with clearing set at 200,000 tokens and compaction at 180,000. The first batch brought context to roughly 167K tokens, under both thresholds, so neither edit acted. The second batch pushed it to about 330K. Clearing fired first and dropped the earliest file reads, and compaction then worked on what remained. Those thresholds were tuned for demonstration, not for production.